**Q: Max number of tunnel clients on one Claude Enterprise MCP tunnel? Per install or total? Helm.**

Three in total, counted across all installs of the tunnel rather than per install. A tunnel client is a pod or a host, and both kinds count toward the same total. If the installs add up to more than three, one client can be refused. The limit matters when you change the certificate option, because that change runs a second install beside the first and both count toward the tunnel limits. On Helm, add up the pods and hosts that already run, then choose the second install's `gateway.replicaCount` so that the sum is at most three.